The finance lead at a podcast transcript editor asks the developer a pointed question: if a studio's Claude account can't be charged, does the cost quietly fall back on us? He had planned an alert to catch surprise charges of that kind.

Under Linked billing, in beta on the Claude API, there is no silent fallback. When Anthropic can't bill the linked customer for a request, the API refuses it, and the developer is never billed in the customer's place. Covering the cost is a deliberate choice: the back end can resend the refused request as one that the developer pays for, by omitting `billing_policy` or by sending this field with the beta header `user-profiles-billing-2026-10-01`:

```json
{"billing_policy": {"bill_to": "self"}}
```

That retry isn't available if Anthropic has limited the organization to billing customers.